Running a sandbox inside a Docker environment that lacks privileged namespaces is possible with Anthropic Sandbox Runtime (srt) on Linux, at a considerable cost in security. Because of that cost, the arrangement is suitable only where some other mechanism already enforces additional isolation. The option that turns this mode on is named `enableWeakerNestedSandbox`.